An organizer of a neighborhood music festival needs two things from her design work: a file that the print shop can use for flyers, and a moving piece to post online. The printer has asked for CMYK color and bleed, and she wonders whether a design made with an AI agent can be delivered that way.

CoDesign, a plugin in the Claude marketplace that gives AI agents a design engine for editable designs, names both outputs. Its listing states that it "Exports print PDFs (CMYK, bleed) and videos." The print PDF export includes the two things her printer requested, CMYK and bleed. The video export covers the online piece. Going by the listing, she can use the same plugin for the printed flyer and for the video.